An admin in a Claude Enterprise organization changes a marketplace's default installation setting, and one organization-owned plugin does not follow. That plugin has stopped inheriting, which happens as soon as its `organization` target is set through the Plugins API, even to a value identical to the default at the time. To make it track the default again, remove its organization-wide setting; group settings stay as they are. The plugin field that reveals the situation reads `false` once inheritance has ended, and its name is `organization_installation_preference_inherited`.